**Q: I remember Claude Code waiting 50 ms before writing each line in screen reader mode. Is that still the default?**

No. The default was `50` before v2.1.287 and is now `0`, so Claude Code doesn't wait. The environment variable `CLAUDE_AX_PREPARK_MS` controls this delay: in screen reader mode (flat text output without decorative borders or animations), it sets how many milliseconds Claude Code waits before it writes a new or changed line. To bring back the earlier delay, set the value yourself:

```bash
export CLAUDE_AX_PREPARK_MS=50
claude
```

Claude Code caps the wait at `5000` milliseconds. The variable requires Claude Code v2.1.233 or later and is ignored in project and local settings.